Enterprise use of AI clustered where two conditions met: the AI's capabilities were at their strongest, and the organizational barriers to adoption were at their lowest. Alongside that concentration, companies were shifting from experimentation to systematic deployment. Both findings came from a study of how industries use AI, based on over 3.5 million anonymized conversations with Claude, which Anthropic published as its 2025 Economic Index.